`DELETE` requests to the Claude Tag API (beta, Claude Enterprise organizations only) are still accepted under a restricted compliance configuration, such as zero data retention, even though every `POST` is refused. Channel removal also works differently for such an organization: it can remove a channel while Claude is on in that channel. Other organizations can't do that and must turn Claude off in the channel first.